**Q: I always figured the prompt cache covered prompts and tool output but skipped Claude's reasoning. Am I out of date?**

That isn't how it works in a tool loop on the Claude API. With prompt caching, a thinking block is cached together with the tool results that come after it. Consider this history:

```text
User:      What's the weather in Paris?
Assistant: [thinking] [tool_use: get_weather]
User:      [tool_result: 20°C, sunny]
```

Here the `thinking` block, Claude's reasoning before the call, goes into the cache with the `tool_result` below it.

Two cautions apply. Return the assistant message whole, with all `thinking` and `redacted_thinking` blocks in their original order. And keep the `thinking` setting fixed until the turn ends, because changing it between a tool call and its result makes cached messages miss.